**Campfire (accounting software company)**

Campfire is a modern accounting software provider whose customers are high-growth tech companies. It uses Claude, Anthropic's AI model, to automate complex accounting tasks and to reduce the time that monthly closes take. Anthropic's customer case study on Campfire lists its industry as financial services, its company size as small, its location as North America, and the product it uses as the Claude Platform.